**Serving a customer whose billing connection has ended**

Once a customer is unlinked in Claude Platform OAuth (beta) Linked billing, attempts to bill them are refused. The refusal arrives as `403 user_profile_billing_not_authorized`, or possibly as `401 authentication_error` when the call carries the customer's own access token, so error handling should expect both. If you want to keep serving the customer and are willing to pay for their requests yourself, the setting to use is `bill_to: "self"`.